**Yesterday I tried a plugin with `--plugin-dir` and figured that installed it. Today Claude Code has no trace of it. What gives?**

That flag doesn't persist anything beyond the session. A plugin loaded this way gets an id ending in `@inline` and loads for that session only. The same origin applies when you start Claude Code with `--plugin-url`, when you set `CLAUDE_CODE_PLUGIN_DIRS`, or when an Agent SDK app passes the `plugins` option. An inline plugin is on for its session by default, with two exceptions: its manifest sets `defaultEnabled: false`, or a settings file sets `"<name>@inline": false`. In that id, `<name>` is the `name` from the plugin's manifest.